**Q: Consultant here, member of four Claude Platform orgs, only one of which I can link. Why did Linked billing still make me choose?**

The picker depends on how many Claude Platform organizations you belong to. Someone in several of them can get the **Select an organization** screen even when a single one is able to link, and in that case the screen lists the organizations that can't link as well. Seeing a name in the list therefore doesn't mean that you can link it.

Choose the organization where linking is possible, keeping in mind that approving needs the Admin or Billing role there. The screen is skipped for people who belong to only one Claude Platform organization. Linked billing is in beta, as part of Claude Platform OAuth.